**Comparison: the design-critique skill with and without connectors**

The design-critique skill belongs to the Design plugin in the GitHub repository anthropics/knowledge-work-plugins, where it lives at design/skills/design-critique/SKILL.md. It gives structured feedback on usability, hierarchy and consistency for designs anywhere between exploration and final polish. Connectors, which link Claude to outside tools, add steps to the review when they are available.

**The baseline instructions.** The skill's usage rule has three branches for obtaining the design. Given a Figma URL, Claude is told to pull the design from Figma. Given a file reference, it is told to read the file. In any other case, it is told to ask the user to describe or share the design. The Consistency check then asks whether the design system is followed, whether spacing, colors and typography are consistent, and whether similar elements behave similarly. The Accessibility check looks at color contrast ratios, touch target sizes, text readability and alternative text for images.

**With a design tool connected.** The skill directs Claude to pull the design directly from Figma and inspect its components, tokens and layers. It also directs Claude to compare the design against the existing design system for consistency.

**With a user feedback tool connected.** The skill directs Claude to cross-reference design decisions with recent user feedback and support tickets.

The two connector conditions are stated separately, so each set of added steps depends on its own connector being connected.